# Briefing: The close-management Skill in Anthropic's Finance Plugin

Anthropic's knowledge-work-plugins repository on GitHub includes a finance plugin, designed primarily for Cowork and also usable in Claude Code. One of its skills, defined in `finance/skills/close-management/SKILL.md`, handles the month-end close. Its frontmatter reads:

```yaml
---
name: close-management
description: Manage the month-end close process with task sequencing, dependencies, and status tracking. Use when planning the close calendar, tracking close progress, identifying blockers, or sequencing close activities by day.
user-invocable: false
---
```

**Stated limits.** The skill says that it assists with close management workflows but does not provide financial advice. It also says that qualified financial professionals should review all close activities.

**Calendar.** The checklist opens with a pre-close phase in the last 2-3 business days of the month. Five close days follow, labeled T+1 to T+5, and T+1 is the first business day after month-end. The soft close, when all journal entries are finalized, comes on T+4. The hard close, when the financial statements are finalized, comes on T+5.

**Minimum duration.** In the skill's account, the critical path sets how short a close can be. A typical path starts with cash, accounts payable and accounts receivable entries. It continues through subledger reconciliations, balance sheet reconciliations, the tax provision, draft financials and management review, and it ends at the hard close.

**Ways to go faster.** The skill names five. Teams can automate the entries that have no dependencies (depreciation, prepaid amortization, standard accruals), pre-reconcile accounts during the month, run independent reconciliations in parallel, set clear deadlines with consequences for late submissions, and use standardized templates to cut reconciliation prep time.